**Our web app is TypeScript, but another service uses a different Claude SDK. Does each one include a helper for Managed Agents preview text?**

Three of them do. The Python, TypeScript and Go SDKs ship an accumulator helper for Claude Managed Agents live previews, so your web app is covered. The helper implements the accumulate-and-reconcile pattern, in which incremental text is buffered and then replaced by the finished message.

In any other SDK, apply the pattern by hand to the generated event types. Start an empty entry on `event_start`, append `delta.content.text` under `(event_id, delta.index)` for each `event_delta`, and swap in the buffered `agent.message` matched by `id`. Close unreconciled previews on `span.model_request_end`. With a helper or without one, run one accumulator per stream connection.